Six channels are available for answering inside a single GoHighLevel conversation through MakeBox's Conversations & SMS for GoHighLevel plugin: SMS, email, WhatsApp, Instagram, Facebook and live chat. The reply is composed with the entire thread taken into account, and nothing goes out until it has been approved. The plugin's skill for writing and sending these answers is called `reply-in-conversation`.